**Q: I've got one identity profile bound at the org level and another bound to a channel. I assume @Claude uses only the channel one there, since it's more specific?**

No, both apply. @Claude resolves identity profiles separately from other configuration fields, as an additive union. The `config-guide` skill of the claude-tag-troubleshoot plugin states that every profile bound to any scope in the chain applies. That chain runs from the channel agent scope through the workspace agent scope to the org-level agent, with agent scopes being overlays bound to a Slack channel or workspace. In your channel, the org-bound profile and the channel-bound profile are both in effect, along with any profile bound to the workspace agent scope. The default model behaves differently, since it is resolved first-non-empty.